**Our sync ran fine for months, then this appeared overnight. Should I rotate the key?**

```text
Compliance API is not enabled for this organization
```

Rotating won't help, because this 400 `invalid_request_error` means that the key is valid. The Claude Compliance API is not enabled for the organization or parent organization that the key belongs to. Every endpoint returns the message until the API is enabled, and returns it again if an administrator turns the API off, which fits a sudden change like yours. Enable the Compliance API, then resend.

One exception applies: for a linked Claude Console organization with Enterprise Frontier Safeguards, certain endpoints keep working while its parent organization's Compliance API is off.